Cleaning datasets, updating older systems and building dashboards are jobs for which Anthropic's Claude for Nonprofits page points nonprofits with data and tech teams to Claude Code. The page names Code the Dream and Direct Relief as organizations whose developers use that coding tool. For creating new tools and services, such as round-the-clock patient support or a curriculum coach for teachers, it points instead to the Claude Platform.